Approving one specific install command that a plugin marketplace declares takes two runs in Claude Code v2.1.271 or later. First, `claude plugin install --json` displays the command without running it and returns a `failed` result. That result reports the displayed command, its plugin and its `sha256` hash inside the `shownCommand` object. The second run, made from your own terminal, passes the hash back. Inside a Claude Code session the hash would do nothing, since the flag that carries it, `--accept-command <sha256>`, has no effect there.